Remove Workspace From Service Account is a Claude API endpoint that takes a service account out of one workspace. It uses the HTTP DELETE method, and both IDs go in the URL path:

```
DELETE /v1/organizations/service_accounts/{service_account_id}/workspaces/{workspace_id}
```

The first placeholder names the service account, and the second names the workspace it should leave. Callers need an OAuth access token with the `org:admin` scope; an Admin API key is not accepted. One exception applies: a service account's implicit membership in the default workspace persists after the call.